**A script named `logo.png` inside a skill or plugin**

Giving a script the name `logo.png` keeps it out of a skill's scan, because for skills the file name alone decides whether the file is skipped. Plugins are treated somewhat differently: an image or PDF there is read when its content is plain text, and only then. Both behaviors come from skill scanning in Claude Desktop on third-party (3P), which skips files such as JPEG and PNG images, PDFs, and dependency lock files like `package-lock.json` based on their names.